**We left `relaunchEnforcementHours` unset, and some Macs still had old Claude Desktop settings well past 24 hours. Why the delay?**

The restart can wait for other things first. The value is 24 if unset, but Claude Desktop v20.12914.0 (2026-12-31) changed the restart that follows it in third-party (3P) deployments. It waits up to 6 hours for uploads, imports, and Terminal commands. It then allows up to 6 more hours while a Mac's keychain is locked. Time asleep doesn't count toward the wait. Changed settings can apply that much later than the hours you configured.

If you set `relaunchEnforcementHours` to `0`, the restart doesn't wait for any of these.